A Claude admin who is ready to configure the connector for the Salesforce in Claude plugin (beta) depends on groundwork done in Salesforce. The credentials to be entered in Claude, a consumer key and a consumer secret, belong to the External Client App and are sent over by the Salesforce admin. Before sending them, that person follows Salesforce's setup guide to switch on the Salesforce MCP server.